Before a handover, Mikael, an operations lead at a logistics firm, wants to write down which roles exist in the firm's Claude organization and then look closely at one of them that his successor keeps asking about.

The Claude Compliance API has two endpoints for these roles, which it calls Compliance Roles. The first lists an organization's Compliance Roles, and the second retrieves a single one:

```
GET /v1/compliance/organizations/{org_uuid}/roles
GET /v1/compliance/organizations/{org_uuid}/roles/{role_id}
```

Both paths identify the organization with `{org_uuid}`. The second adds `{role_id}`, the parameter that picks out one role. Mikael calls the list endpoint for the overview in his handover notes, then calls the second endpoint with the identifier of the role in question to fetch that role alone.